**Why the same finding can be rated differently**

One company may treat a launch issue as a "Blocker" while another marks it "Needs work." Three things decide the rating: which jurisdictions apply, which sector regimes govern the product, and how the company has calibrated its risk in `~/.claude/plugins/config/claude-for-legal/product-legal/CLAUDE.md`. For that reason Claude is told not to call a fact pattern a problem, or clear it, until the regimes for the product's sector, audience and jurisdictions have been researched. Only the categories themselves stay stable. This is how Anthropic's product-legal plugin frames its Eight-Category Launch Review Framework.